A podcast producer presses Enter to start recording in a voice assistant script and gets `OSError: [Errno -9999] Unanticipated host error`. The message says nothing about what to change. She works on a Mac, and her co-host wants to try the same script on Windows.

The ElevenLabs <> Claude cookbook, part of the anthropics/claude-cookbooks repository, files this error under microphone permissions, together with the case where the microphone is simply not accessible. The fix is a privacy setting in the operating system.

On her Mac, she goes to System Preferences → Security & Privacy → Privacy → Microphone and enables Terminal, or her Python IDE if she works from one. If her co-host meets the same symptom on Windows, he opens Settings → Privacy → Microphone and enables microphone access for Python/Terminal.